**`disable_parallel_tool_use` in a single-call Claude agentic loop**

`tool_choice={"type": "auto", "disable_parallel_tool_use": True}` is the setting paired with a Claude API loop that processes one tool call per response. Such a loop selects its call with `next(...)`, which takes only the first `tool_use` block. The setting is passed on every `client.messages.create` request, both the initial one and those inside the loop. A loop written to handle parallel calls, iterating over all `tool_use` blocks, leaves this `tool_choice` out. The Anthropic Python SDK example uses `claude-opus-5-6`, with `tools` and `messages` as your definitions and history.

```python
response = client.messages.create(
    model="claude-opus-5-6",
    max_tokens=1024,
    tools=tools,
    tool_choice={"type": "auto", "disable_parallel_tool_use": True},
    messages=messages,
)

# Inside the loop, when response.stop_reason == "tool_use":
tool_use = next(block for block in response.content if block.type == "tool_use")
```